# Local storage in the Claude Science desktop app

The standalone Claude Science desktop app has closed, and Claude Science is now in Claude. Access ended on December 16, 2026, or January 8, 2027 for Enterprise. The end of access doesn't delete a member's saved work, and the member can add it to Claude at claude.ai/move-claude-science. Because the old app kept content on each member's own computer, IT teams need two terms to find it.

**The default data folder** is `~/.claude-science/` on macOS and Linux and `%USERPROFILE%\.claude-science\` on Windows. It contains config.toml, the file of settings that admins can deploy through device management. No key in config.toml is required, and the app starts when the file is absent. Sign-in tokens and the shared package environment also sit in this folder, no matter where the member's work is kept.

**The data directory** holds that work: conversations, generated artifacts, delegation configurations and workspace files. The app stores them as a local database plus files, in one subfolder per organization, named orgs/`<organization-id>`/. Unless another location has been set, the data directory and the default data folder are the same folder.

Anthropic doesn't host a copy of these folders. Custom Data Retention and Org Data Export therefore don't reach them, and an organization's endpoint tooling governs them as it would any other local application data. Some data from the app does go to Anthropic, including the session transcripts that Enterprise organizations can access when the Compliance API is enabled.